The Meeting SDK authorization reference is a file in the Zoom plugin (partner-built/zoom-plugin) of Anthropic's knowledge-work-plugins GitHub repository. It explains how the Zoom Meeting SDK authenticates users who are joining meetings: the SDK relies on signatures in the form of a JWT, short for JSON Web Token. The reference states that these signatures must be generated server-side, and the reason it gives is protection of the SDK Secret.